**Q: `onMeetingStatus` gives me numbers. What do they mean?**

According to the Pattern 3 example (REST API + Meeting SDK events) in the Zoom plugin from anthropics/knowledge-work-plugins, the Zoom Meeting SDK `onMeetingStatus` event uses four status codes: 1 is connecting, 2 is connected, 3 is disconnected and 4 is reconnecting. The event signals meeting status changes for the meeting that the user has joined in the browser. The example registers it through `ZoomMtg.inMeetingServiceListener()`, logs the data, and records the mapping in a comment:

```javascript
ZoomMtg.inMeetingServiceListener('onMeetingStatus', (data) => {
  console.log('📊 Meeting status:', data);
  // status: 1=connecting, 2=connected, 3=disconnected, 4=reconnecting
});
```